**Form submitted, page unchanged**

During Claude connector sign-up (beta), someone submits a form on your site and the browser simply remains where it was. The redirect may have been blocked by your own Content Security Policy. To let it through, allow both the origin of Claude's `redirect_uri` and `https://auth.claude.com`. Those values go in the policy's `form-action` directive, which is the part capable of blocking the redirect.